**Where does the advice in the AI-native SDLC playbook on Claude Academy actually come from? Theory, or something people really do?**

It comes from practice. The Claude Academy playbook on the AI-native software development lifecycle (SDLC) gathers many of the real best practices that Anthropic's Applied AI team carries out every day for customers. Note the word "many": the playbook consolidates a large share of those practices and doesn't claim to be the full set. Its authors meant it as a practical, actionable resource, and it ends with a list of documentation that a platform team needs in order to set up the controls it describes.